**Fields in the Get User example response**

Get User, the beta Claude API endpoint `GET /v1/organizations/users/{user_id}`, retrieves one organization member by user ID. Its example response with status 200 is a JSON object that has six fields: `id`, `added_at`, `email`, `name`, `role` and `type`. All six hold string values in that example, and none of them is nested.

```json
{
  "id": "user_01WxYzAbCdEfGhJkMnPqRsTu",
  "added_at": "2024-10-30T23:58:27.427722Z",
  "email": "user@example.com",
  "name": "Jane Doe",
  "role": "admin",
  "type": "user"
}
```